Two setup jobs and the Admin permission stand between a team and the fullest OpenTelemetry configuration for Claude. Code has to be prepared with the Anthropic SDK, and a destination has to be created through the Admin API or the Claude Console. The result covers any client, even the OpenAI SDK, and is supported on the Claude API, Claude Platform on AWS, and Claude Models on Google Cloud (Anthropic managed). This configuration is SDK tracing and API tracing used together.